**Q: The client library my Managed Agents agent uses checks the key's format locally and refuses the vault placeholder. Am I stuck?**

No, this is one of the cases where you keep the secret host-side. With a vault `environment_variable` credential in Claude Managed Agents, the agent's shell sees an opaque placeholder and the real value is substituted at egress. That's the first option to check for cloud environments, but it doesn't fit in four situations:

- self-hosted sandboxes, where env-var credentials are not yet supported
- clients that reject the placeholder via local format validation, which is your case
- secrets that must never leave your infrastructure
- calls that need host-side binaries

For these, declare a custom tool on the agent. Your own process makes the authenticated call when an allowed `agent.custom_tool_use` arrives, then answers with `user.custom_tool_result`.